A finance reviewer reading test output from a workshop inventory agent asks why the rules would let it pass over the cheapest supplier for a fast-selling item.

The expedite rule in the reorder-policy skill of StockPilot, Anthropic's example agent from Code with Claude 2026, explains it. The rule applies when

```
on_hand / avg_daily_sales < lead_time_days
```

Stock divided by average daily sales gives days of cover. If that is less than the supplier's delivery time in days, the item will run out before the order arrives. Claude is then told to pick the supplier with the shortest lead time even if it is not the cheapest, and to note "expedited" in the purchase order. In the skill's example, SKU-0057 has 38 units and sells 18.2 a day, which is 2.1 days of cover against a 7-day lead time, so the order is expedited.